# Moving standing instructions out of the user's message

A chess-coaching site written in Rust pastes "keep it short and think hard" at the front of every player's question before sending it to Claude. The developer would like proper settings in place of that pasted text.

In the Anthropic Rust SDK (beta), optional request parameters are extra methods on `MessageCreateParams::builder()`, chained before `.build()`:

```rust
let question = MessageParam::user("Why is my knight badly placed on a5?");
let params = MessageCreateParams::builder()
    .model(Model::ClaudeOpus5_6)
    .max_tokens(1024)
    .messages([question])
    .system("Be brief.")
    .thinking(ThinkingConfigAdaptive::new())
    .output_config(OutputConfig::new().effort(EffortLevel::High))
    .build();
let message = client.messages().create(params).await?;
```

`.system()` carries the system prompt, the standing instruction for the request. `.thinking()` takes the adaptive thinking configuration, `ThinkingConfigAdaptive::new()`. `.output_config()` takes an `OutputConfig`, whose `.effort()` method sets the effort level, here `EffortLevel::High`. The player's message now holds only the chess question.